`finally` is where Anthropic's example Python async tool loop for the Claude Messages API does its cleanup. The block runs whenever the loop stops, including after a failed request or an error during a wait. It adds to `messages` any final results that the loop never sent. For each call that is still running, meaning its latest result has `status: "running"`, it stops the underlying work and ends the call with a `failed` result in `messages`.